Marek, a game developer, has a ritual for long coding sessions. When things feel crowded, he asks Claude for a recap, copies it into a text file, opens a new session and pastes the recap back in so he can keep working on his inventory system.

Claude Code has a command for that goal:

```
/compact
```

It runs compaction manually. Compaction summarizes the important details and removes unnecessary tool call results, freeing space in the context window, the finite working memory Claude has. The command compacts everything up to the point where Marek runs it, and Claude keeps a memory of the earlier inventory work.

The same process happens automatically when a session approaches the context limit, and `/compact` lets Marek choose the moment. Manual or automatic, compaction can lose details, so he may need to restate a fine point afterward.